Fewer than a third of aggregate questions were answered exactly right when Claude Sonnet 5 had to read a table from its prompt. The table held 1,862 rows of public liquor-sales data, pandas supplied the reference answers, and the three runs on August 19, 2026 averaged 6.67 correct out of 25 (scores of 6, 7, and 7). The conditions limit the result: no prompt caching, a 4,000-token cap on output, and thinking turned off, since the default setting cannot finish with the CSV in the prompt. Anthropic labels this configuration the in-context arm of its data-file question set.